**To compare my requests, Claude's cache diagnostics must keep my prompts, right? What's its ZDR and HIPAA status?**

It does not keep them. For cache diagnostics, the Messages API feature that compares consecutive requests to explain prompt cache misses, Anthropic stores neither the raw text of your prompts nor Claude's outputs. The comparison uses a briefly retained fingerprint made of cryptographic hashes and token-count estimates.

For zero data retention (ZDR), the feature is eligible on a qualified basis, and restrictions apply to Covered Models. It is not HIPAA eligible, so ZDR eligibility should not be read as covering HIPAA. These statuses apply to `/v1/messages` requests that include `diagnostics`.